A platform engineer named Tomás is setting up several Claude Code Action workflows for his company's repositories. One should leave feedback on pull requests; another should edit documentation and commit the result. He needs to know which permission strings to grant for each job.

The solutions guide for `anthropics/claude-code-action` lists four common tool permissions: `Bash(gh pr comment:*)` for PR comments, `mcp__github_inline_comment__create_inline_comment` for inline comments, `Read,Write,Edit` for file operations, and `Bash(git:*)` for Git operations. The guide's examples pass them through `--allowedTools` in `claude_args`.

For the reviewer, Tomás picks the two commenting permissions:

```yaml
claude_args: |
  --allowedTools "mcp__github_inline_comment__create_inline_comment,Bash(gh pr comment:*)"
```

For the documentation job, he uses the file and Git permissions, as the guide's documentation sync example does:

```yaml
claude_args: |
  --allowedTools "Read,Write,Edit,Bash(git:*)"
```